Nadia's Model Context Protocol (MCP) client forwards exactly the scopes that the resource server lists, and some customers' users keep getting logged out. Her workaround is a hand-maintained table of providers that need an extra scope.

SEP-2207, an MCP proposal created on 2026-02-04, offers a check based on metadata. When a client can store refresh tokens securely and wants one, and the Authorization Server metadata contains `offline_access` in its `scopes_supported` field, the client MAY add `offline_access` to the resource server's list of scopes before making authorization requests. Nadia can drop her table: read the Authorization Server metadata, look for `offline_access` in `scopes_supported`, and append it only when it is there. The step is optional, and the server may still decline to issue a refresh token. She should verify details in the current MCP specification, which is authoritative.